Kofi administers Claude for a design agency and has restricted which outside network destinations Claude may reach. He assumes that setting covers everything Claude does when staff hand it multi-step jobs, then learns that Claude pulled information from a web search.

Claude Cowork, the feature running those jobs, has unique risks because of its agentic nature and internet access. It respects current network egress permissions, the rules on outbound network access, but those permissions don't apply to the web fetch tool, the web search tool, or MCPs, including Claude in Chrome. Web fetch runs server-side and is limited to search results and URLs the user has shared.

On Team or Enterprise plans, an owner has separate switches: web search in Organization settings > Capabilities, and Claude in Chrome in Organization settings > Claude in Chrome.